**Q: I added `@review-security.md` to `REVIEW.md` and merged it to our default branch. We don't use branch protection. Code Review should pick up the file anyway, right?**

No. Claude Code's Code Review expands an include line (a line with only `@` and a file name) only when it reads `REVIEW.md` from a protected branch. There, the file's contents replace the line.

On an unprotected default branch, `@review-security.md` remains in `REVIEW.md` as plain text, and the security rules aren't pulled in. If the pull request under review changes `review-security.md` itself, the line is left out altogether.

To make the include work, protect the default branch. A classic branch protection rule counts, as does a ruleset with **Restrict updates** turned on or with **Require a pull request before merging** and at least one required approval.